The MCP Infrastructure Working Group, which looks after shared infrastructure and automation for the Model Context Protocol project, is not meant to start from nothing. According to its charter, initial work should build on the `modelcontextprotocol/access` GitHub repository, found at https://github.com/modelcontextprotocol/access, and on the existing service repositories. That same repository is where access for the group's own membership is managed.